The per-hook `timeout` setting gives an individual Claude Code `SessionEnd` hook more time than the 1.5-second default. Claude Code also keeps an overall time budget for `SessionEnd` hooks, and that budget rises automatically to match the highest per-hook `timeout` found in the settings files, up to 60 seconds. Two limits apply. Raising the budget this way doesn't extend other hooks, so one without its own `timeout` keeps the default. Timeouts set on hooks provided by plugins don't raise the budget.